# Test log: three misbehaving calls against a wrapped MCP server

Before a launch, an engineer staged faults on an internal recordings server. The setup was Claude Managed Agents (beta, header `managed-agents-2026-04-01`), a `claude-opus-5-6` agent, and a Python SDK worker in a self-hosted sandbox. The worker was the MCP client and served the server's tools as custom tools: the agent emits `agent.custom_tool_use`, and the worker answers with `user.custom_tool_result`.

**Test 1: the server reports a tool error.** Expected result: the worker posts an error tool result, which the model can read and react to.

**Test 2: the tool returns an audio block.** Expected result: also an error. Some MCP content has no equivalent in a tool result, and audio blocks and resource links both belong to that group.

**Test 3: the tool never answers.** Expected result: this depends on the MCP client's timeout. The engineer set one when opening the session:

```python
from datetime import timedelta
from mcp import ClientSession

ClientSession(read, write, read_timeout_seconds=timedelta(seconds=60))
```

With the timeout in place, a hung call ends as an error result. The failure arrives sooner and is easier to read than a stalled call.

**A fault that produces no error.** The engineer added a fourth item for review: a successful result whose text contains instructions. A wrapped tool's results, along with its name and description, enter the model's context as untrusted input. That input can influence how the agent uses its other tools, `bash` on the worker host among them. A timeout does nothing about this case. The controls are to wrap only servers that you operate or trust, and to declare only the tools that the agent is meant to use.